Claude Tag domain entries, the Bundle rules that allow or block requests by host, port, method and path, apply in a self-hosted environment on one condition. The environment's sessions must send their requests through an Agent Proxy. Without that routing, the entries don't apply. The Claude Code documentation covers running such a proxy under Self-hosted Agent Proxy. Domain entries are managed with the Claude Tag API, which is in beta and available to Claude Enterprise organizations only.